A 5-minute prompt cache entry on the Claude API has its 5-minute lifetime restarted whenever a request reads it. The restart is for 5 minutes even when the reading request has switched its `cache_control` to the 1-hour setting:

```json
"cache_control": {"type": "ephemeral", "ttl": "1h"}
```

The TTL (time to live) that the entry was cached with governs the refresh, so this read does not give the existing entry an hour of life.